Hana approved her team's shared tool server weeks ago, yet after updating Claude Code she is asked about it again when she opens the repository. Comparing the two places, she sees that her saved approval spells the server's name a little differently from the project's file.

The file is `.mcp.json`, which lists a project's MCP servers, the outside tool providers that Claude Code connects to. Claude Code 2.1.323 (November 12, 2026) changed approvals for these project servers to match the server's exact name. An approval entry written in another spelling no longer counts as a match, and Claude Code asks again.

Nothing is wrong with the server. Hana can answer the new prompt, and if she maintains approval entries herself, she needs to write each name exactly as it appears in `.mcp.json`.